`--ignore-not-found` is the flag on the `kubectl delete` that clears the fixed-name Secret `tunnel-setup` before a Helm install of a Claude Enterprise MCP tunnel stores a new setup token. The step belongs to correcting a wrong domain or ID when setup created the certificate authority.

```bash
kubectl -n mcp-tunnel delete secret tunnel-setup --ignore-not-found
(
  printf 'Setup token: '; read -rs TOKEN; echo
  [ -n "$TOKEN" ] && printf %s "$TOKEN" |
    kubectl -n mcp-tunnel create secret generic tunnel-setup \
      --from-file=setup-token=/dev/stdin
)
```

Success prints `secret/tunnel-setup created`. Use your own install name if it differs from `mcp-tunnel`. Research preview tunnels need release 3.0.0 or later.